A team on Google Cloud that wants fast mode with Claude Opus 5.5 can get it through an Anthropic-run service that uses Google Cloud IAM for access control and Google Cloud Marketplace for billing. Anthropic's changelog confirms that the mode is available for that model on this service, which is called Claude Models on Google Cloud (Anthropic managed).